An orchestra's scheduling assistant uses a Claude Enterprise MCP tunnel. After a token leak, the Owner sees one certificate more than the engineer's list explains. The engineer recalls an unfinished certificate authority (CA) replacement, but nobody wrote down the old fingerprint.

A CA, old or new, can account for one certificate without a record, provided all three conditions are true:

- A case for adding another CA applies: a failed or unfinished replacement or a lost CA whose old server certificate a proxy might still serve, a once-connected install printing nothing or an unlisted fingerprint, or a return to the old CA.
- A running proxy might still serve that CA.
- No record of its fingerprint exists.

When they all hold, the Owner revokes no certificate on the tunnel, contacts the Anthropic account team, and checks the tokens anyway. A certificate that remains unknown still calls for the compromised MCP tunnel response.